**Blind spots of `prefix_diff.py --scan`**

`prefix_diff.py --scan` recognizes only the forms that its regexes describe, and an application can always express an edit some other way. An empty result is therefore no proof that a harness complies with preserved thinking, the Claude API check under which models such as Claude Fable 5.2 require the content before a `thinking` block to match. The instrument for detecting edits is the pair diff, which compares consecutive captured requests:

```text
python3 shared/preserved-thinking-migration/prefix_diff.py captures/conversation-0001.jsonl
```